# Incident review: OAuth stalled after the login page

**Context.** A team connected an internal MCP server to Claude Platform with an MCP tunnel (research preview). The server uses OAuth, and the authorization server accepts traffic only from an allowlist of source IPs.

**Cause.** Users' browsers could reach `/authorize`, but the allowlist blocked Anthropic's back end from `/token`, `/register` and the discovery endpoints, so the flow failed.

**Choice.** Allowlisting Anthropic's egress ranges was one option. The team preferred to send the backend-to-backend calls through the tunnel and leave `/authorize` on the existing public hostname.

**Change 1.** The tunnel proxy gained a route for the authorization server, followed by `docker compose restart mcp-proxy` (a Helm install uses `helm upgrade`):

```yaml
routes:
  mcp: http://your-mcp-server:8080
  auth: http://your-auth-server:8080
```

**Change 2.** The authorization server's `/.well-known/oauth-authorization-server` document was split across two hosts. Only `authorization_endpoint` names the allowlisted host, and the other URLs use the tunnel's domain:

```json
{
  "issuer": "https://auth.<tunnel-domain>",
  "authorization_endpoint": "https://<your-allowlisted-host>/authorize",
  "token_endpoint": "https://auth.<tunnel-domain>/token",
  "registration_endpoint": "https://auth.<tunnel-domain>/register",
  "code_challenge_methods_supported": ["S256"]
}
```

**Change 3.** The MCP server's `/.well-known/oauth-protected-resource` document was updated to name the tunnel hostname as its authorization server:

```json
{
  "resource": "https://mcp.<tunnel-domain>",
  "authorization_servers": ["https://auth.<tunnel-domain>"]
}
```

**Result.** Browsers still request `/authorize` at a hostname the allowlist already includes. Token requests, registration and discovery from Anthropic's back end now arrive through the tunnel, and the allowlist itself was not edited.